Café owners order from a wholesale bakery through a chat window and often ask about delivery cutoffs. The bakery's Go developer has the retrieved cutoff rule in a struct and the owner's question in a text block, but cannot see how to get both into one message for Claude.

The struct is `anthropic.SearchResultBlockParam`, the Anthropic Go SDK's form of the Claude API `search_result` block for citable retrieved text. It enters a user message through `anthropic.ContentBlockParamUnion`, a union type whose `OfSearchResult` variant holds a pointer to the struct. That union is passed to `anthropic.NewUserMessage` alongside other blocks:

```go
rule := anthropic.SearchResultBlockParam{
    Source:    "https://bakery.example.com/delivery",
    Title:     "Delivery cutoffs",
    Content:   []anthropic.TextBlockParam{{Text: "Orders close at 2 pm for next-day delivery."}},
    Citations: anthropic.CitationsConfigParam{Enabled: anthropic.Bool(true)},
}

msg := anthropic.NewUserMessage(
    anthropic.ContentBlockParamUnion{OfSearchResult: &rule},
    anthropic.NewTextBlock("When do orders close?"),
)
```

The `&` supplies the pointer that `OfSearchResult` takes.